At least one year separates release from retirement for the Mythos model that came out on September 1, 2026: it cannot be retired before September 1, 2027. That model is Claude Mythos 5.1, whose status reads Active (verification required). A verified organization scheduling an upgrade can consult the migration guide for the move to Claude Mythos 5.2, which now holds the place of current Mythos model.